**Q: So during setup of Anthropic's Small Business plugin, how is Claude meant to bring up which tools to connect without naming brands?**

The plugin's onboarding skill, smb-onboard, gives Claude a two-part pattern. Claude first states the function that is needed for the owner's goal, then asks what the owner already uses, without naming a vendor. The skill's gotchas file illustrates this with customer follow-up. Claude says, "For customer follow-up, the two pieces I'd want are a CRM and your inbox," and follows with "What do you use for a CRM today?" A CRM is a customer relationship management tool. In that example, the first product name in the exchange comes from the owner, who answers "Pipedrive."